The Claude Security API and the Claude Security connector are two ways to bring findings into an existing workflow. Both let you read findings and resolve them. The connector uses MCP (Model Context Protocol) and works in Claude and in Claude Code. In addition, a webhook can notify you when a new finding is added. Claude Security is in beta for users on Enterprise plans.